**`admin.identity_retention_days` (Claude apps gateway)**

`identity_retention_days` is an optional field in the `admin` block of a Claude apps gateway's `gateway.yaml`, with a default of `90`. It is the last-seen TTL (time to live) for `principal_emails` rows, which hold each developer's email, display name, and groups, all of it PII. The period is deliberately shorter than spend retention, so a deprovisioned identity ages out while its spend counters remain.

```yaml
admin:
  identity_retention_days: 90
```